Before asking Claude anything, engineers at a bicycle manufacturer are supposed to paste their text into an internal web form that flags unreleased model names. Many skip the form, and the developer who maintains it wants the check to run every time.

The company is a Claude Enterprise organization, so Inference hooks fit. The developer rebuilds the checker as an AI security server, which is an HTTPS service that the organization or its security vendor operates. When a user submits a governed prompt, Anthropic sends the conversation transcript to that server and waits for a verdict of allow or deny before inference runs. A denied request never reaches the model. Security and compliance teams use Inference hooks to enforce data policies inline, and developers build the server that evaluates each request. The feature is limited to Claude Enterprise organizations.